**The `gen_ai.request.*` attributes on Anthropic SDK spans**

The request attributes on an Anthropic Python SDK OpenTelemetry span record what a Messages API call asked for. `gen_ai.request.model` and `gen_ai.request.max_tokens` are the base pair. The others appear only when the caller sets the matching option: `gen_ai.request.temperature`, `gen_ai.request.top_p`, `gen_ai.request.top_k`, `gen_ai.request.stream`, `gen_ai.request.reasoning.level`, `anthropic.thinking.type`, and `anthropic.beta`. The `gen_ai.request.reasoning.level` attribute holds the effort setting. OpenTelemetry tracing in the SDK is in beta, and attribute names can differ from one version to the next.